**Q: Is there a way to force everyone in our Claude organization to log back in periodically, even people who use it every day?**

Yes. The setting is called Shortened session length, and it sets a maximum session length for all users in your organization. Once it is on, each user has to sign in again when the chosen period runs out. Activity doesn't extend the clock, so someone who has been working in Claude continuously is still asked to sign in again at the limit. On Enterprise plans, it can be configured by Owners, Primary Owners, and members with a custom role whose Identity & Access permission is set to "Can manage." Console Admins can configure it too.